Repeated risk detection failures on a self-hosted Claude Managed Agents server call for two checks: whether the server's inference credential is able to call `claude-haiku-5-5`, and whether the provider's requirements are met. The inference provider's answer is recorded as `status` in the server log's `call failed` lines. A single failure may simply come from the server shutting down mid-check, so retry first with **Run check** or let the next check run. These steps apply when the page says "Failed" or "Last check didn't finish".